Renata is tidying her list of connected apps in Claude's Settings and is about to disconnect one she rarely opens. Two panels on her phone's home screen depend on it. Both are custom widgets from Claude for Android, in beta on the Pro, Max, and Ultra plans.

The first widget uses the app directly, so disconnecting makes it lose its saved data. The second gets a digest from a scheduled task that was set up to read that app. It loses its saved data too, but the task keeps running until she deletes it under Scheduled.

Disconnecting one app may not clear everything. Data that a task took from her other connected apps can stay until she deletes the widget.